**I don't want to share the actual desktop. Can a Zoom Video SDK for Linux app feed its own content into the share instead?**

Yes. The Zoom plugin's singleton-hierarchy guide in anthropics/knowledge-work-plugins shows a custom share source for this. You create an object of type `IZoomVideoSDKShareSource` and hand it to the Share Helper's `startSharingExternalSource()` method. The Share Helper is the `IZoomVideoSDKShareHelper` object that controls your own share, and it comes from `getShareHelper()` on the SDK object:

```cpp
IZoomVideoSDKShareHelper* share = video_sdk_obj->getShareHelper();

IZoomVideoSDKShareSource* source = new MyShareSource();
share->startSharingExternalSource(source);
```

In that example, `MyShareSource` stands for your own class, held through an `IZoomVideoSDKShareSource*` pointer. An ordinary screen share uses `startShare()` on the same helper.